Cutting off a Claude-made Home Screen widget from Claude or a connected app works immediately on the current device. Other devices stop when the widget next tries the app or Claude, or when the Claude app is opened, and "Update in Claude" then shows. The switch is in Artifacts under "···" and "Permissions," or on the web under the title's menu, "Details," and "Permissions." Revoking a connected app means tapping "Pause widget and delete data," which costs the widget its saved data. Custom widgets in Claude for iOS are a Pro, Max, and Ultra beta.